Between patients, a dentist promoting his clinic has little time to reject one warped smile after another. How many tries should Claude make on its own before bothering him? The QuickDesign skill, in the anthropics/claude-plugins-community repository, sets the number for banana edits, its term for image edits made with Nano Banana.

Claude uses 1-2 silent regenerations to fix obvious anatomy problems before involving him. The skill's reasoning is that a retry is cheap, about 12 credits, while the user's attention is not. The silent retries have a limit, though. If the third generation still has issues, Claude surfaces both problem versions, so the dentist can decide which path to tweak instead of leaving Claude to guess.